Just to have somewhere legal to put the keyword `await`, the author of a board-game rules helper wrote an extra asynchronous wrapper method around his Claude request, plus a routine for dumping the reply field by field. Neither is required for a quick test.

In the Anthropic C# SDK, `client.Messages.Create(...)` and its beta counterpart `client.Beta.Messages.Create(...)` are both awaited. A `Program.cs` of top-level statements, meaning code placed directly after the `using` lines, accepts that `await` at file level. The object that comes back can be passed whole to `Console.WriteLine`.

```csharp
using System;
using Anthropic;
using Anthropic.Models.Messages;

AnthropicClient client = new();

var reply = await client.Messages.Create(new MessageCreateParams
{
    Model = "claude-opus-5-6",
    MaxTokens = 1024,
    Messages = [ new UserMessageParam { Content = "Explain worker placement in two sentences." } ],
});

Console.WriteLine(reply);
```

A beta request is awaited and printed the same way, using types from `Anthropic.Models.Beta.Messages`.